**Q: Is "the response started" the same moment as "the user has something to read"? I'm unsure which to log for a Claude API chat feature.**

Those are two separate measures. Time to first token (TTFT) ends as soon as the response starts, and it counts even when that first token is thinking. Time to first visible output ends later, at the first output that a person or your application can use.

When the model thinks before answering, the usable output comes only once the thinking is done, so it can trail TTFT by many seconds. For a chat feature where someone is waiting on the first words, time to first visible output is the measure that captures that wait. Logging both shows how large the gap is.